Every few weeks, Priya, an office coordinator at a design agency, opens a notes file, copies a paragraph of instructions for Claude, and pastes it into the chat. The agency's developers already run an MCP server, a program that gives Claude tools it can call, and she asks whether the paragraph could live somewhere better than her notes.

It can live on that server. An MCP server can offer a saved message as a prompt. Claude Code and the Claude app both list an MCP server's prompts in a menu, so Priya can pick the message there and send it without typing it out. With the MCP Python SDK, a developer creates the prompt by writing a function that returns the message and placing `@mcp.prompt()` on the line above it.